What Claude can view or modify in a firm's MyCase data is limited by the permissions of the person making the request. If a user's MyCase account can't see or change a record, Claude acting for that user can't either. This follows from how access works in the 8am MyCase plugin for Claude: the user signs in with a personal MyCase account, and each request executes as that user in MyCase, 8am's legal practice management software.